**Claude Models on Google Cloud (Google managed) and missing ZDR terms**

Claude Models on Google Cloud (Google managed) has a possible extra step when the Verification Portal doesn't display the **Platform Zero Data Retention terms**, the terms for offering zero data retention (ZDR) to your own customers. You might first have to link a project for **Customer use**. Before continuing, ask your Anthropic account team which project should be linked, and read about keeping ZDR off a Google Cloud project.